**`Anthropic(open_telemetry={"tracer_provider": provider})` and omitted keys**

`Anthropic(open_telemetry={"tracer_provider": provider})` names one OpenTelemetry setting of the Anthropic Python SDK, yet it also decides the others. Every nested key missing from the dictionary falls to its default, whatever the environment says. The client below therefore runs in `metadata_only`, the content mode that leaves prompts and responses out of spans, even in a process where `ANTHROPIC_OPEN_TELEMETRY_TRACES_CONTENT_MODE=content` is set.

```python
client = Anthropic(open_telemetry={"tracer_provider": provider})
```

Here `provider` is a tracer provider, the OpenTelemetry object that creates spans and passes them to your exporter.